How long can a single synchronous Messages API response be, and how much context can the model hold? For verified organizations calling `claude-mythos-5-2`, the response tops out at 128K tokens and the context window is 1M tokens. A developer could, for example, send screenshots alongside a lengthy written report and receive a text summary, because input can be text and images while output is text. These are the capabilities of Claude Mythos 5.2.